"I want to sell abroad, but where do I even start?" A maker of knitted baby blankets has been on Etsy for years and cannot remember which languages her shop has switched on. She has time to translate into one or two languages this season, and she does not know which should come first.

Her question matches `choose-languages`, one of five skills in the Translate Listings for Etsy plugin from the Claude marketplace. The skill does two things. It shows which languages an Etsy shop has turned on, and it helps the seller choose which of the possible languages to translate into first. Its description names three occasions for using it: when a seller asks about Etsy languages, about selling abroad, or about where to start with translations. The translating itself belongs to other skills in the same plugin, `translate-listing` and `translate-many-listings`.